**I took a connector's `id` and was about to put it into the `connector_requests/...` path. Is that the right identifier?**

No, that path expects a different one. The Connectors API (beta, Claude Enterprise, not available with HIPAA readiness enabled) uses two path parameters:

- `{connector_id}` is a connector's `id`, used in `/v1/organizations/connectors/{connector_id}` and its `rbac_roles` path.
- `{directory_connector_id}` is the `directory_connector.id` found on a request or a block, used under `connector_requests` and `connector_request_blocks`.

Read the value from the request entry itself. When you get to the people involved, any entry that names a member already carries that member's user ID, name and email address. Every call needs the `anthropic-beta: ce-connectors-2026-09-16` header.